Carlos is refactoring a large test suite with Claude Code and spends much of the day approving one routine shell command after another. He wants fewer interruptions, while keeping those commands limited in where they write and what they connect to.

Auto-allow fits this need. It is a sandbox mode for Claude Code's Bash sandboxing, the feature that runs Claude's shell commands within limits set by the operating system. Auto-allow approves most sandboxed Bash commands for him, so he sees fewer permission prompts. It covers most such commands rather than all of them, so some prompts can still appear.

To turn on sandboxing, Carlos runs `/sandbox` in Claude Code and chooses a sandbox mode. Sandboxing runs on macOS, Linux and WSL2, and on Linux and WSL2 he installs two packages first. The sandbox can catch mistakes but isn't a security boundary.